While reviewing a pull request, Omar, a release manager at a game studio, spots a leftover in `package.json`. The team has moved its build-notes agent to Anthropic's renamed SDK, yet the file still lists `@anthropic-ai/claude-code` at `"^0.0.42"`. A teammate suggests editing just the name and leaving the number as it is.

The name alone isn't enough. During a TypeScript or JavaScript migration from the Claude Code SDK to the Claude Agent SDK, a remaining `@anthropic-ai/claude-code` entry gets replaced with `@anthropic-ai/claude-agent-sdk`, and the version range gets updated along with it, for example from `"^0.0.42"` to `"^0.3.0"`:

```json
"@anthropic-ai/claude-agent-sdk": "^0.3.0"
```

This step applies only if the old package is still listed after running `npm uninstall @anthropic-ai/claude-code` and `npm install @anthropic-ai/claude-agent-sdk`. Omar asks for both edits before he approves.